Whenever his engineering group reorganizes its code repositories, Felix has to bring the organization's Claude setup in line. He tried to loop over the repos in Rust and fetch each one by its own identifier, but found no call of that shape.

In the Anthropic Rust SDK, the repositories of a Claude Tag bundle (a beta organization resource identified by `bundle_id`) are handled by `client.beta().organization().claude_tag().bundles().repositories()`. It has just two methods, and both target `/v1/organizations/claude_tag/bundles/{bundle_id}/repositories`: `retrieve(RepositoryRetrieveParams)` uses `GET`, and `update(RepositoryUpdateParams)` uses `POST`. Both return `BetaClaudeTagBundleRepositories`.

No repository ID appears in that path, and there is no `create`, `list` or `delete`. Felix should organize his sync job by bundle: call `retrieve` to see the current repositories, then call `update` when they need to change.